Establishing what really happened before anybody takes action is the stated goal of one plugin in Claude's marketplace on claude.com. The idea is to settle the facts first and decide second, for instance before a payment is approved or a claim is acted on. That plugin, credited to an author called Lex, is named "What If the Detective Built This."